`client.beta().sessions().events().send(...)` sends events to a Claude Managed Agents session in the Java SDK's beta namespace, and a user message is one such event. The call takes the session ID and an `EventSendParams`. The message is built with `BetaManagedAgentsUserMessageEventParams`, gets its text from `addTextContent`, and is attached with `addEvent`. The variable `session` holds the result of `client.beta().sessions().create(...)`.

```java
client.beta().sessions().events().send(session.id(), EventSendParams.builder()
    .addEvent(BetaManagedAgentsUserMessageEventParams.builder()
        .addTextContent("Review the auth module")
        .build())
    .build());
```